`/pdf-viewer:annotate`, a command in Anthropic's PDF Viewer plugin, includes comments and shapes among its annotation types. Comments come in two kinds: note, which is a sticky note, and freetext, which is visible on the page. Shapes come in three kinds: rectangle, circle and line. Claude can draw on these types when it proposes and applies markup to a PDF with the user.